**Is 70% of input from the cache good enough?**

A Claude agent loop that reads 70% of its input from the cache is below the roughly 80% line at which a developer should hunt for whatever is breaking prompt caching. For comparison, Anthropic's directional figures from one full day of real traffic put the median at 84%, with the best tenth of loops at 94% or above. Deep into a task, full-price input should be under 1% for a well-built loop.